Reviewing pull requests at a small game studio, a lead programmer faces two chores: making sure the team's AI coding tool is introduced to the project's layout and documents, and making sure its commits follow house style. He would like both handled in writing rather than by repetition.

On Skyline, the open source protein analysis software from the University of Washington's MacCoss Lab, principal developer Brendan MacLean covers these needs with two separate Claude Code skills. Skills are an open format for giving agents capabilities and expertise. His skyline-development skill orients Claude to the Skyline project and its documentation. His version-control skill encodes the project's own conventions for commits and PRs (pull requests). Both are among his most-used skills. The lead programmer could follow the same split, writing one skill that introduces the project and another that records how commits and pull requests should look.